**I cloned anthropics/k12-teacher-skills and want to test the skills for my own use case. How is the repo organized, and where should I look?**

Look in `evals/`. That directory contains the evaluation framework for the skills, along with guidance on adapting it to your own use case. The other directory described in the repository's layout is `plugin/`, which holds the main skill content bundled as a plugin. Besides the skills, `plugin/` includes teacher-focused third-party MCP servers. Those servers are available for users to enable. In short, read `plugin/` to see what the skills contain, and use `evals/` to evaluate them.